A front-end contractor named Tomás has built an HTML widget that will appear inside an AI chat application. He was about to hand-write his own messaging layer between the widget and the chat application around it.

He can skip that work. In MCP Apps, the Model Context Protocol extension for interactive UIs, the `App` class handles communication between the UI and the host, meaning the application that renders it. The class comes from the `@modelcontextprotocol/ext-apps` package. In his TypeScript UI module, Tomás imports it and creates one instance with a name and a version:

```typescript
// src/mcp-app.ts
import { App } from "@modelcontextprotocol/ext-apps";

const app = new App({ name: "Get Time App", version: "1.0.0" });
```

The same package also supplies server-side helpers for registering tools and resources, imported from `@modelcontextprotocol/ext-apps/server`. The UI code imports `App` from the package root.